# Decision guide: which stop timeout does your Claude Code self-hosted runner need?

In a Claude Code self-hosted environment (public beta on Team and Enterprise plans), a runner that receives `SIGTERM` refuses new sessions and starts its drain, a graceful shutdown, unless a flag defers it. The stop timeout is how long your supervisor waits after `SIGTERM` before killing the process. Find the case that fits your flags.

**Everything is at defaults.** Allow at least 80 seconds. That is 0 for `--drain-wait-sec`, 5 for `--session-stop-grace-sec`, 60 for `--post-session-hook-timeout-sec` and a fixed 15 of headroom.

**You set `--push-outcome-on-release`.** The total grows by 30 seconds, to 110 when the rest are at defaults.

**You changed other shutdown settings.** Start a single runner with your flags and use at least the figure in its startup line `This runner needs up to`. The `--drain-wait-sec` wait is already counted in it.

**You set `--defer-shutdown-max-min`.** This flag, which requires Claude Code v2.1.238 or later, delays the drain past the first signal, so the timeout must also span the time before the drain begins. The runner prints a larger number after the `This runner needs up to` line, and that larger number is the one to use.

**You set `--retire-at`.** Check the gap between the retire time and the moment the host stops. It must fit typical turns finishing, the wait for background tasks and the logged shutdown time. Work out the retire time at every launch, for example as `date +%s` plus the runner's intended lifetime.

**You're sizing the orchestrator.** None of the above applies to the `claude self-hosted-runner orchestrator` process. Size its `--shutdown-drain-sec` and its own stop timeout separately.